**Which Console page, and one bucket or two?**

*I'd like to enable EFS on a workspace we already have without writing code. I see there are two storage settings. Do I need a separate bucket for each?*

One bucket goes in both. In the Claude Console, open the existing workspace's **Data retention** page and select **Enterprise Frontier Safeguards** (EFS). Choose your bucket for both storage settings, choose your key if you use one, and save. This route isn't available for the Default Workspace or a workspace on Legacy zero data retention, and a workspace linked to one customer follows separate rules. If the workspace carries traffic, get its customers' user profiles approved first, because Anthropic can refuse requests without an approved ID once EFS is on.